When an organization routes its AI traffic through an LLM gateway, Microsoft Foundry, Google Cloud Vertex AI, or Amazon Bedrock, Claude.ai model access settings are not what decides which models its staff see in Word. Two other things decide it: what that platform provides and how the admin has configured the deployment. This is how model availability works for the Claude for Word add-in on a third-party platform, so a question about a missing model there belongs with the admin's configuration and the platform.